**Reused the container, files are there, but my Python variables are gone. I'm on `code_execution_20250825`. Bug?**

That's expected on that version, which supports Bash commands and file operations without REPL state persistence. For the Python interpreter state, such as variable bindings, to carry from one Claude API request to the next, three conditions must hold together:

- The tool version is `code_execution_20260120` or later.
- You use programmatic tool calling, where code running in the sandbox calls your request's other tools.
- The requests reuse the same container, by passing back an earlier response's container ID.

Check your model too. Claude Haiku 4.5 accepts `code_execution_20260120` and `code_execution_20260521`, but programmatic tool calling and the state persistence that depends on it aren't available there, so both versions behave like `code_execution_20250825`.